`CLAUDE.md` is where Lydia Hallie's article "Maximizing the value of your Claude Code sessions" recommends recording the two or three commands a user runs all day, quiet flags included, written as the user would type them. Its example for running a single test file is:

```
npx vitest run <file> --reporter=dot
```

The article also notes that Claude will often cut noisy output itself using flags and `tail`, and that the docs contain a small hook that rewrites noisy commands before they run so only the lines that matter come back.